**After I added the cumulative metrics variable to managed settings on our laptops, Code tab sessions lost their egress allowlist. We use the Claude apps gateway. How are those related?**

You're missing a companion setting. Whenever you add `OTEL_EXPORTER_OTLP_METRICS_TEMPORALITY_PREFERENCE` to a machine's managed settings in a Claude apps gateway deployment, also set `parentSettingsBehavior: "merge"` in the highest-priority source on that machine.

Without it, Code tab sessions under a `cli` policy lose the egress allowlist, which matches what you saw. Those sessions and Cowork sessions also lose other policy that Claude Desktop passes as parent settings. Apply the setting on every machine where you added the variable. For Code tab sessions under a `cli` policy that run over SSH, that machine is the remote host.